**Decision guide: which MCP working group owns your topic?**

The Improved Primitives priority area of the Model Context Protocol (MCP) roadmap covers the work of several working groups (WGs). Use the subject of your idea to choose among three of them.

**Your idea concerns what a tool call returns.** Take it to the Core Primitives Working Group, which coordinates proposals for improving MCP's core primitives and is named in the roadmap under Improved Primitives. Its current focus is three problems with tool results: their shape, their stability and their audience. A complaint that a tool's result schema changes between calls, or that a result does not say who it is for, fits here.

**Your idea concerns content annotations.** This also belongs to the Core Primitives Working Group. The roadmap assigns primitive annotations to it, and the group has to decide whether content annotations apply to tool results and resources or are deprecated if they turn out not to be useful.

**Your idea concerns how a client learns what a server offers.** Progressive discovery is the roadmap item about clients learning a server's tools and resources as they need them. Although it sits in the same priority area, the Core Primitives Working Group lists it as out of scope. The Progressive Disclosure WG handles it.

**Your idea concerns files.** Scoped file operations and filesystem-like resource semantics are the work of the File Uploads WG. The roadmap places that work under Improved Primitives too, which makes it a related group of Core Primitives.

For a topic that matches none of these, note that the roadmap leaves the rest of the priority area open for the Core Primitives Working Group to define.